Managing a Snapchat Ads budget, an audience or a lead form from Claude, or pulling a report, falls within what Markifact claims for its Snapchat Ads MCP. By the company's account, each change that the MCP makes waits until the user approves it, so an edit to a budget, for example, needs the user's consent first. These functions appear in the Claude marketplace listing for the plugin Snapchat Ads by Markifact.